An organization on the claude.ai Team plan cannot call the usage report endpoint `/v1/organizations/usage_report/messages` or the cost report endpoint `/v1/organizations/cost_report`. Those endpoints, known as the legacy Usage and Cost API, sit inside the Admin API, and Team plan organizations have no access to the Admin API. Access is possible for a company that has a Claude Console organization, with the calls made for that organization.